**Briefing: the verifier patterns in the math-olympiad plugin**

The math-olympiad plugin, published in Anthropic's claude-plugins-official GitHub repository, includes a reference file called `verifier_patterns.md`, titled "Verifier Patterns — Olympiad Subset". Its intended reader is a verifier that has no tools and can only reason. Every pattern is a mental check to run on a candidate proof, and the file describes the patterns as the specific ways proofs go wrong that self-verification misses.

*Origin.* By the file's account, real research sessions produced 59 patterns. The 13 kept in this subset are the ones that need no grep, fetch or compute.

*Standing instructions.* Two triggers are set out at the top of the file. After any positive finding, the verifier runs Patterns 18 and 19. On any proof that feels too short, it runs Pattern 40.

*Pattern 18, "Tautological reduction".* This check is for a chain of reductions that ends with "estimate X would finish it". The verifier plugs each identity that the chain has already proved into X. Getting back the starting conjecture, or something at least as strong, means the chain went in a circle. In the file's example, "Suffices to show ∫|P|² ≤ C·H" reduces nothing, because the chain had itself proved ∫|P|² = H + 2Re(OD') exactly.

*Pattern 19, "Derived obstruction vs base obstruction".* When one obstruction kills 3 or more independent approaches, the verifier computes the disputed property on the original object, before any reduction. The obstruction may belong only to a proxy, meaning an object that a reduction produced. The illustration uses the Hessian, the matrix of second derivatives: the phase log(2πm−θ) has det(Hessian) = 0, while the base phase nθ − t·log(n) has a Hessian with det = −1.